**I denied `aws-external-anthropic:Create*` and `aws-external-anthropic:Delete*` to freeze our skills on Claude Platform on AWS, yet someone still published a new skill version. How?**

Version changes belong to a third IAM action that neither wildcard matches. `UpdateSkill` authorizes both adding a version (`POST /v1/skills/{id}/versions`) and removing one (`DELETE /v1/skills/{id}/versions/{version}`). Your `Create*` deny stops `CreateSkill` but leaves version creation open, and your `Delete*` deny stops `DeleteSkill` but leaves version deletion open, even though that route uses the HTTP `DELETE` method.

To shut every write route under `/v1/skills`, deny these three actions:

```text
aws-external-anthropic:CreateSkill
aws-external-anthropic:UpdateSkill
aws-external-anthropic:DeleteSkill
```